**If I let my warehouse staff connect Claude to Fulfil, could they end up seeing records their Fulfil accounts don't normally allow?**

According to Fulfil's listing in the Claude marketplace, no. Access through the Fulfil connector is scoped to the person asking. Every request runs as the signed-in user over OAuth, and it carries that user's permissions, model access and record rules. The listing states the result directly: "Claude can't see or change anything that user couldn't already see or change in Fulfil." A staff member who has no access to a given record in Fulfil therefore gets no access to it by asking Claude, whether the request is to view the record or to edit it.